**Q: A colleague told me Nuro leaves Claude Code agents running through the night and has PRs waiting in the morning. Is that accurate?**

Yes, that matches Anthropic's account. In an article dated August 7, 2026, Anthropic said Nuro was running Claude Code's auto mode across its research and engineering orgs. Auto mode replaces per-action permission prompts with a classifier that checks each tool call, which lets Claude work autonomously for longer stretches. Nuro used it to power overnight research agents that hill-climb evaluation metrics, meaning they work step by step to improve those scores. The agents return finished pull requests (PRs) by morning, and those PRs are delivered for review.